**Our company runs Claude Code through Google Vertex AI, and another team goes through an LLM gateway with telemetry off. A colleague says AGENTS.md won't be picked up in setups like ours. Right?**

Your colleague is describing older versions. Claude Code 2.1.281 (September 23, 2026) changed AGENTS.md support to also work on Amazon Bedrock, Google Vertex AI, Microsoft Foundry, LLM gateways, and sessions with telemetry disabled. Your Vertex AI setup is on that list, and both conditions of the other team's setup, the LLM gateway and the disabled telemetry, are on it too. Have each team run `claude --version` and confirm 2.1.281 or later.